Ravi, a mobile tech lead, keeps a list of recurring cleanups after Claude Code sessions: a generated class that was edited by hand, files left unformatted, and once an API key that nearly got committed. He has been catching these by reading every diff.

Claude Code hooks address this list. A hook is a deterministic check that runs on each action matching it, registered in `.claude/settings.json`. During the build phase, hooks can:

- block edits to protected paths such as generated classes or a frozen package
- run the formatter and linter after file edits so drift never accumulates
- keep credentials out of the diff
- back any skill whose policy has to hold without exception

The last item matters because a skill, a `SKILL.md` file of instructions for Claude, is only advisory. Ravi keeps each hook fast and scoped to the changed file, leaving the full test suite for the commit or PR.